Anthropic's compliance credentials for its commercial products, such as Claude for Work and the Anthropic API, are four in number. The first is a HIPAA-ready configuration, for which a BAA is available. The second is ISO 27001:2022, the credential for Information Security Management. The third is ISO/IEC 42001:2023, which concerns AI Management Systems. The fourth is SOC 2, maintained in both Type I and Type II. This list applies to the commercial products, and consumer plans such as Claude Free, Pro and Max are addressed separately.